# How to page through a telemetry destination's workspaces with curl

List Telemetry Destination Workspaces, a beta organization endpoint of the Claude API, returns the workspaces on a telemetry destination's workspace list one page at a time. These steps collect the whole list.

**1. Request the first page.** Put the destination's ID in `DESTINATION_ID` and send no `page` parameter:

```bash
curl https://api.anthropic.com/v1/organizations/telemetry_destinations/$DESTINATION_ID/workspaces \
    -H 'anthropic-version: 2026-10-21' \
    -H "Authorization: Bearer $ANTHROPIC_API_KEY"
```

With no `limit` in the request, a page holds 20 entries.

**2. Read the entries.** Each item in `data` looks like this one from the example 200 response:

```json
{
  "created_at": "2019-12-27T18:11:19.117Z",
  "telemetry_destination_id": "telemetry_destination_id",
  "type": "telemetry_destination_workspace",
  "workspace_id": "workspace_id"
}
```

Save each `workspace_id`. The item also names its destination, carries a `created_at` timestamp, and has the `type` value `"telemetry_destination_workspace"`.

**3. Choose a page size.** The optional `limit` query parameter takes any number from 1 to 1,000. A larger value means fewer requests for a long list.

**4. Follow the cursor.** If `next_page` is a string, store it in `CURSOR` and pass it back as `page`. The cursor is opaque, so send it exactly as received:

```bash
curl -G https://api.anthropic.com/v1/organizations/telemetry_destinations/$DESTINATION_ID/workspaces \
    --data-urlencode "limit=500" \
    --data-urlencode "page=$CURSOR" \
    -H 'anthropic-version: 2026-10-21' \
    -H "Authorization: Bearer $ANTHROPIC_API_KEY"
```

**5. Stop at null.** The last page has `next_page` set to null. Repeat step 4 with each new cursor until that happens.